At a regional grocery delivery startup, the cloud lead keeps finding keys with no expiry date in the config files of services that call Claude through Amazon Bedrock. Asking people in chat to stop has not worked.

Those keys are long-term bearer tokens, which AWS calls Amazon Bedrock API keys. An administrator can stop IAM users from calling Bedrock with them by writing a policy. One token is accepted by both the `bedrock-mantle` and `bedrock-runtime` endpoints, so the policy needs two Deny statements, one for each endpoint. Both statements set `Resource` to `*` and carry a `StringEquals` condition requiring the endpoint's own condition key to equal `LONG_TERM`. The `bedrock-mantle` statement denies `bedrock-mantle:CallWithBearerToken` and tests `bedrock-mantle:bearerTokenType`. The `bedrock-runtime` statement denies `bedrock:CallWithBearerToken` and tests `bedrock:bearerTokenType`. The policy prevents using such tokens, not generating them.